Zapier's influencer marketing dashboard, built by Matt Brown with Claude Cowork, has a data architecture centered on a Zapier Table in which every influencer investment is a row. Several automated sources progressively enrich each row. A web scraper pulls current view counts, the Bitly API captures click-through data, and Zapier's Databricks warehouse supplies downstream conversion and product-upgrade metrics. A Zap then transforms the table into a JSON feed, which the dashboard's front end consumes.